**Why did my Managed Agents session go idle?**

I got the idle webhook. What's the smallest query that tells me the cause?

**Answer:** In Claude Managed Agents (beta), list the session's events and fetch only the newest idle event. Set `types` to `session.status_idle`, `order` to `desc`, and `limit` to `1`. Then read `stop_reason.type` on the event returned.

Some clients spell the parameters differently:

| Client | Type filter | Order | Count |
| --- | --- | --- | --- |
| curl | `types[]` | `order` | `limit` |
| CLI | `--type` | `--order` | `--max-items` |
| C# and Go | `Types` | `Order` | `Limit` |

Filter on the event name, `session.status_idle`. The similar `session.status_idled` is the name of the webhook, not of the event.